# Decision guide: which scopes to request when signing in with Claude

A scope names something that an app asks to receive. Signing in with Claude, currently a beta service, offers four of them, and either client type may request any of the four. The `scope` parameter is mandatory and takes one or more values. It travels in the query string of a standard authorization request or in the body of a pushed authorization request.

| The app needs | Set `scope` to |
| --- | --- |
| To identify the person | `openid` |
| The person's email address too | `openid email` |
| The person's name too | `openid profile` |
| Both details | `openid email profile` |
| Both details and a refresh token | `openid email profile offline_access` |

**Is `openid` optional?** An app that wants an ID token, which identifies who signed in, has to include it. The `email` and `profile` scopes add their details to that ID token, and both depend on `openid`.

**Does the app need a refresh token?** If so, request `offline_access`. The resulting refresh token stands for the rest of the requested scopes. One setup step comes first: enabling **Offline access** on the app's **Permissions** tab. The other three scopes, `openid`, `email`, and `profile`, are already on when an app is created for sign-in.

**Will the person have to choose an organization?** Not if the request stays within these four scopes and carries no `connection_type`. In that case no organization is needed and the approval page skips the selection. Any other request, such as one for Linked billing, requires one of the person's Claude organizations.

**Should only colleagues get in?** Use the app's **Who can link** setting, which can confine sign-in to members of your organization.